A surgeon has twenty minutes between cases to skim a colleague's draft trial document. He wants the overview, the visit timetable and the reasoning about harm versus gain. The draft was produced with the clinical-trial-protocol skill, a Claude Code skill in Anthropic's anthropics/healthcare repository, so its fixed table of contents tells him where to look. Section 1, Protocol Summary, has three parts: 1.1 Synopsis, 1.2 Schema and 1.3 Schedule of Activities (SoA). Section 2, Introduction, holds 2.1 Study Rationale, 2.2 Background and 2.3 Risk/Benefit Assessment. That last subsection is split three ways: 2.3.1 Known Potential Risks, 2.3.2 Known Potential Benefits, and 2.3.3 Assessment of Potential Risks and Benefits. He reads 1.1 for the overview, 1.3 for the schedule and 2.3.3 for the weighing of risks against benefits. The numbering is predictable because the skill's Step 2 instructs Claude to use this outline exactly.